An administrator may ask where a page lives after a developer has Claude Code turn session output into a shareable dashboard on claude.ai. The answer is Anthropic-operated infrastructure, which holds the content of every such page. Claude Code calls these published pages artifacts. An internal tool that needs a backend is a different case and should be deployed on the organization's own infrastructure instead of being published as an artifact.